**Say two allowlists share nothing at all. Does the platform just drop the search tool from that subagent?**

It does not. In a Claude Managed Agents multiagent session (beta, header `managed-agents-2026-04-01`), when the combined `allowed_domains` lists have no domain in common, the web tool stays available to the agent listed in `predefined_agents` of `subagents`, but every call fails. Each `web_search` or `web_fetch` call returns a `url_not_allowed` error whose text includes `no domain is permitted`, and the tool description tells the model the same thing. This happens, for example, when the session's agent allows only `example.com` and the listed agent allows only `example.org`. Keeping the listed agent's `allowed_domains` inside the session agent's list avoids it.